**I manage config through environment variables. What's the variable for adding an `audience` parameter to the token exchange on self-hosted Claude Managed Agents?**

No such variable exists. Extra parameters go in `inference.credentials.exchange.params`, a map of up to 16 names and values that you can set only in the YAML settings file. `inference.credentials.exchange.headers`, the map of extra headers for the token endpoint, is file-only too, and every value must be quoted.

```yaml
inference:
  credentials:
    exchange:
      params:
        audience: "model-gateway"
      headers:
        X-Tenant: "42"
```

The names and values are examples. `inference.credentials.exchange.ca_file`, the path of a PEM file with the certificate authorities trusted for the token endpoint, does have a variable: `CMA_INFERENCE__CREDENTIALS__EXCHANGE__CA_FILE`. All three apply only with `inference.credentials.supplier: oauth_exchange`.